**Q: The MCP tools show up in my Claude Code plugin, but calls to them fail. Where do I start?**

The plugin-dev toolkit's mcp-integration guide gives four things to check when calls to MCP (Model Context Protocol) tools fail. First, make sure authentication is valid. Second, confirm that the parameters match the tool's schema, the description of the inputs the tool accepts; the `/mcp` command shows tool schemas and descriptions. Third, check that the required parameters are provided. Fourth, read the debug logs, which come from running Claude Code like this:

```bash
claude --debug
```

The guide treats failing calls as a separate problem from tools that are not available at all, which has its own checklist.